Claude Tag's keyword search covers public channels across the Slack workspace, the same search any workspace member has. Claude Tag (Claude working in Slack channels) can't run it from a channel with guests or from a Slack Connect channel, one shared with another company. Because of this search, a channel allowlist keeps protected health information (PHI) out of Claude Tag's reach only if workspace policy already keeps PHI out of public channels. Where that policy can't be relied on, pair Claude Tag with a separate Slack workspace that has no PHI.